The Agent Proxy is the component that injects the Stripe credential for the Claude Tag Stripe connector. It adds the credential at the network boundary, which lies outside the sandbox. The credential in question is the key that an admin entered in the **Claude's secret key** field, which should be a Stripe restricted key with read-only resource permissions.